**My main agent has a skill called `report`, and a teammate gave one of its subagents a completely different skill also called `report`. Is that OK? We're about to upgrade self-hosted Claude Managed Agents from 0.18.0 to 0.20.0.**

Not after the upgrade. Skill names must be unique in 0.20.0: if an agent and its subagents have two different skills that share the same `name`, you can't create a session. A setup like yours is one of the things that works in 0.18.0 and fails in 0.20.0.

You have two fixes. Rename one of the two skills so that the `name` values differ, or remove one of them. Do it before the maintenance window, and check the agent together with all of its subagents, since the rule covers them as a group.